PowerShell users who want proof that an LLM gateway's URL and credential work, before launching Claude Code, can post a single-token message to the gateway's `/v1/messages` endpoint. For a gateway that reads keys from `x-api-key`, the `Invoke-RestMethod` call looks like this:

```powershell
Invoke-RestMethod -Method Post -Uri "$env:ANTHROPIC_BASE_URL/v1/messages" `
  -Headers @{ "x-api-key" = "$env:ANTHROPIC_API_KEY"; "anthropic-version" = "2023-06-01" } `
  -ContentType "application/json" `
  -Body '{"model": "claude-sonnet-4-6", "max_tokens": 1, "messages": [{"role": "user", "content": "."}]}'
```

With a bearer token, the first hashtable entry becomes `"Authorization" = "Bearer $env:ANTHROPIC_AUTH_TOKEN"`. Set the `$env:` variables in that PowerShell session first, since the call reads them from there.